# Design note: three paths through the Wolfram Alpha tool for Claude

The Claude Cookbook's Python recipe for the Wolfram Alpha LLM API (April 3, 2024) gives Claude a tool called `wolfram_alpha`, with `claude-haiku-5-5` as the configured model. Its description tells Claude that the tool queries the Wolfram Alpha knowledge base and is useful for mathematical calculations, scientific data and general knowledge questions. A question can take one of three paths.

**Path 1: a tool call that succeeds.** The recipe's example run asked "What are the 5 largest countries in the world by population?" The first reply stopped with `tool_use` and contained a text block followed by a `tool_use` block for `wolfram_alpha`. The `search_query` input was the question itself, unchanged. When Wolfram Alpha answers with HTTP status 200, the response body becomes the tool result.

**Path 2: a tool call that gets another status.** The function `wolfram_alpha_query` ends with this check on the HTTP response:

```python
if response.status_code == 200:
    return response.text
else:
    return f"Error: {response.status_code}: {response.text}"
```

A non-200 status produces a string, not an exception. That string is passed to Claude as the tool result, so paths 1 and 2 share the same follow-up code.

**Path 3: no tool call.** When the first reply has a stop reason other than `tool_use`, the recipe makes no second request and sets `response = message`, using that first message as the response.

All three paths end in one loop over Claude's response, which takes the text of the first block of type `"text"`:

```python
final_response = None
for block in response.content:
    if block.type == "text":
        final_response = block.text
        break
```